Ten minutes after a teammate asked Claude to pull a recipe costing from the restaurant group's internal MCP server, the engineer returns from a coffee break, searches the log, and gets nothing back. Nothing has necessarily broken; the engineer simply looked too late.

The check for a test tool call through an MCP tunnel in Claude Enterprise on Docker Compose is:

```bash
docker compose logs --since 2m mcp-proxy | grep "request completed"
```

Here `mcp-proxy` is the tunnel stack's proxy service, and `--since 2m` limits the output to the last 2 minutes of its log. A call made earlier than that falls outside the window. The fix is coordination: have the teammate repeat the request to Claude, then run the command within 2 minutes of it. Any `request completed` line written for that call should then appear in the output.